**New to this. For a fast preliminary run comparing Claude model, effort and thinking settings, which eval tasks do I use, and what if some settings don't fit?**

Use a subset of the eval that is stratified, big enough for the latency percentile you chose, and that still contains your hardest tasks.

When this quick first pass can't hold every configuration (one model, effort and thinking combination), postpone those with the highest measured cost and seconds per task. Base that on measurements, never on list price. One safeguard applies: keep each model in the pass at its default settings, so that no model is left out entirely, even when its other effort or thinking variants have to wait.